Arrays passed to `sessions.update()` as `tools` or `mcp_servers` overwrite the corresponding arrays of an `idle` Claude Managed Agents (beta) session completely. To add a single tool, a developer fetches the session with `GET`, edits the list and returns it with `POST`. The returned list has to retain the toolset's `default_config` and `configs`, plus the `permission_policy` of every custom tool. If those settings are dropped, the policy reverts to `always_allow` and the web tools come back on.